A developer building an event-planning assistant parses numbered lists out of the agent's prose whenever it needs the customer to pick a venue or a menu. The parsing breaks often.

The Claude Agent SDK for Python has a structured route: the built-in `AskUserQuestion` tool, which asks the user clarifying questions during execution. Its `questions` input holds 1 to 4 questions. Each has a `question` string with the complete question, a `header` shown as a very short chip or tag of at most 12 characters, 2 to 4 `options`, and a `multiSelect` boolean that allows several selections when true. He can size his interface around those limits.

```python
{
    "questions": [{
        "question": "Which meals should be catered?",
        "header": "Meals",
        "options": [
            {"label": "Lunch", "description": "Midday buffet"},
            {"label": "Dinner", "description": "Seated evening meal"},
        ],
        "multiSelect": True,
    }]
}
```